# Test plan: error handling in our Plugins API client wrapper

The wrapper manages plugin versions (stored snapshots of a plugin's files) for a Claude Enterprise organization. Each case below stubs one Plugins API response and states what the wrapper should report.

**Uploads to `POST /v1/organizations/plugins/{plugin_id}/versions`**

1. *Well-formed body.* The request sends `files[]` and `release_notes`, the same fields as plugin creation, and meets the same upload requirements.
2. *Manifest name mismatch.* The plugin is named `sales-toolkit` and the manifest's `name` differs. The API returns `400`. Expected message: fix the manifest `name`.
3. *Oversized request.* A body over 200 MB returns `413`.
4. *Skill name clash.* For a plugin in the library marketplace, a version that adds a skill named like an organization skill returns `409 skill_name_taken`. Expected message: rename the skill, or remove the organization skill in claude.ai.
5. *Incomplete registration.* On `503 registration_pending`, the wrapper reports the version as stored, with registration not completed.
6. *Other server errors.* On any other `5xx`, the wrapper reports storage as unknown. A test fails if the wrapper claims that nothing was stored.

**Paths that contain `{version}`**

7. *Manifest string used as an ID.* Passing `1.5.0`, which is a `manifest_version` value, returns `400` because it lacks the `pluginver_` prefix. The wrapper should pass the version's `id`, the same value that `served_version_id` holds.
8. *The literal `latest`.* It is exempt from the prefix rule only where an endpoint allows it. Getting a single version accepts it; downloading a version's files does not.
9. *Foreign ID.* A value that starts with `pluginver_` but is not a version of the plugin in the path returns `404`.